**Which skills, and in what order, for the Virtual Agent KB sync in the Zoom plugin?**

Three skills, chained like this:

1. `virtual-agent`
2. `zoom-rest-api`
3. `zoom-oauth`

That is the skill chain listed for the "Virtual Agent Knowledge Base Sync Pipeline" use case in the partner-built Zoom plugin for Claude, in the GitHub repository anthropics/knowledge-work-plugins. The chain opens with `virtual-agent`, continues with `zoom-rest-api` and ends with `zoom-oauth`. The use case applies when knowledge base (KB) content lives outside Zoom and must stay synchronized for Zoom Virtual Agent responses.